**So our app has a stop button that sends an interrupt to a Claude Managed Agents session. If someone clicks it before grading has even begun, do we still hear that the outcome ended?**

Yes. In Managed Agents (beta), whenever a `user.interrupt` arrives while an outcome (a task graded against your rubric) is active, you get a `span.outcome_evaluation_end` event with `result` set to `interrupted`. This holds even if evaluation hadn't started. The session is left `idle`, ready for a new outcome or a conversational turn.

One exception matters for your button. An interrupt sent while the session is paused at its session budget is accepted and ignored, and the outcome stays active. Don't have your app wait for an `interrupted` result in that state.